**Q: My understanding is that with the Find Your Great connector, Claude looks at my work record but doesn't change it. Have I got that right?**

Yes. The Find Your Great connector on the Claude marketplace gives Claude read-only access to your Find Your Great work record. That record is what Find Your Great assembles from Slack, GitHub, Linear and your meetings: what you worked on, what you decided and what changed as a result. The purpose of the access is to let you ask about your own work in plain language instead of reconstructing it from memory. You can ask Claude something like "What did I work on this week?" rather than piecing the week together yourself.